Anthropic's open-source plugins cover three areas: financial services, legal and finance teams, and code modernization. The financial services group spans equity research, financial analysis, private equity, and fund administration. Anthropic's guide "The AI investment firm" describes each plugin as a starting point that the firm can adapt to its house methods.